**Is a GitLab plugin required for the Claude Tag connector?**

*Someone told me the connector is useless until you install a plugin. True?*

No. The Claude Tag GitLab connector works without any plugin. The connector holds the access token that lets Claude reach the GitLab REST API, and a plugin is an optional companion.

If your plugin marketplace includes a GitLab plugin, pairing it with the connector is worthwhile because it helps Claude know how to call the API. You add it on the **Skills and plugins** tab (https://claude.ai/admin-settings/claude-tag?access=plugins). If your marketplace has no GitLab plugin, set up the connector alone from the **Claude's connectors** tab and it will still function.